**Q: Every new session in the claude-quickstarts Daytona demo takes a while to get going. What's the delay, and are the shell commands at startup built from webhook data?**

The delay comes from `_spawn()`, the function that starts the runner in the anthropics/claude-quickstarts Daytona demo. It runs `pip install` inside each fresh sandbox, which adds 10 to 15 seconds before `sandbox_runner.py` starts. For production, the demo's README advises baking the SDK into a custom Daytona image and dropping that line.

The commands are not built from webhook data. The two commands that `_spawn()` runs in the sandbox are constants, so nothing from a webhook or a work item is interpolated into a shell command.